Read-only or read-and-write access is one difference between the two ERP choices in Claude for Manufacturing, Anthropic's plugin for plant work, where each plant connects just one. The read-only option is set up as a custom connector in Claude's connector settings, with an MCP server address obtained from the company's Infor administrator; that option is Infor M3. The option that both reads and writes needs no account ID, because signing in selects the account; that one is Oracle NetSuite.